**Postmortem: repeated side effects after a refused agent turn**

*Background.* A research agent on the Claude API used `claude-opus-5-5` with the Resumable Messages beta enabled. One turn had already run server tools and produced several complete blocks when it ended in a `refusal` stop. `stop_details.resumption.type` was `available_on_other_model`, meaning that another model could take over.

*Fault 1: a refused tool call was executed.* The agent loop ran every tool call it found before looking at the stop. Tool calls from a refused response must never be run. The loop now inspects `stop_details.resumption` first and branches on `available_on_other_model` or `unavailable`.

*Fault 2: server tools ran twice.* The retry sent only the conversation from before the turn. The contents of `messages` select the behavior: with none of the turn's blocks, the other model starts again, and server tools can run a second time. Had `messages` ended in all the turn's complete blocks, including those of the refused response, the other model would have taken over instead. A turn in which no block completed also starts again.

*Fault 3: the restart was untidy.* Starting again is a valid choice, but it has obligations that the agent missed. The client discards the turn's earlier blocks, clears the incomplete block from the display, and sends `container` as the turn's first request did.

*What worked.* The retry went out within the 5-minute window, with the token in `resumption.token`, no `fallbacks`, and `model` set to one that a fallback credit retry allows.

*Follow-up.* A planned move to message threads needs one more change: there, the retry must send the full conversation, either in a new create request or without `thread`.